A single plan is meant to be enough for everything MakeBox offers for GoHighLevel: it covers every MakeBox tool and every MakeBox plugin made for GoHighLevel, so a user of several such plugins needs no separate plan for each. This claim about the MakeBox plan comes from the Claude marketplace listing of the plugin named Conversations & SMS for GoHighLevel.